A column holding `3/8/26`, `2026-03-08` and `March 8 2026` together has a date issue, because its formats are mixed. A categorical column with `usa`, `USA` and `Usa` has a casing issue. Number cells carrying a stray `%`, `,` or `$`, or numeric values saved as text, count as number-as-text. Spaces at the start or end of a value, or doubled spaces, count as whitespace. These definitions are what Claude looks for under the clean-data-xls skill in the financial-analysis plugin of anthropics/financial-services.